A contractor named Luis was handed Datadog credentials to adjust some alerts, and every change he sends comes back as `403`. He wants to know what to ask the client to fix.

Datadog application keys, sent in the `DD-APPLICATION-KEY` header, inherit the role of the user who created them. The Datadog API reference in the `datadog-api` skill of Anthropic's claude-tag-plugins repository lists these common causes of a `403`:

- a read-only user trying to mutate, meaning change data
- an org-scoped key used in the wrong org
- a key lacking the `logs_read_data`, `monitors_write` or `incidents_read` RBAC (role-based access control) permission

Luis can call `GET /api/v2/current_user` to see who the key belongs to. He can then ask whether that person is read-only, whether the key matches the org, and whether it has `monitors_write`.